**Structured outputs in the Anthropic Ruby SDK**

Structured outputs are a feature of the Anthropic Ruby SDK that constrains Claude's responses to follow a specific JSON schema. Because the reply has a known shape, extracting structured data from it becomes easier. You define the expected format with the `output_config` request parameter, for example by passing a class that inherits from `Anthropic::BaseModel`. In the code below, `anthropic` is an `Anthropic::Client`.

```ruby
class FamousNumber < Anthropic::BaseModel
  required :value, Float
end

message = anthropic.messages.create(
  model: "claude-sonnet-5-6",
  max_tokens: 1024,
  messages: [{role: "user", content: "give me a famous number"}],
  output_config: {format: FamousNumber}
)
```